**Budget and capacity estimate for a Claude Sonnet 5 workload on Claude in Amazon Bedrock**

Suppose a team expects a peak of 3 million input tokens per minute (TPM) and 300,000 output TPM on the `bedrock-mantle` endpoint, and estimates $1,000 a month at global pricing. The figures are illustrative.

**Step 1: confirm the model has a global endpoint.** Claude Sonnet 5 does. The rest of the list is Claude Fable 5.1, Fable 5, Opus 5.5, Opus 5, Opus 4.8, Opus 4.7, Sonnet 5.5, Haiku 5.5 and Haiku 4.5.

**Step 2: price the two endpoint types.** Global routing spreads dynamically over all available regions to maximize availability and carries no premium, so the estimate stays at $1,000. A regional endpoint resolves to a single specified region, serves data-residency requirements, and adds 10 percent, which gives $1,100.

**Step 3: note where direct single-region routing exists.** Seven regions are marked "In-region only", meaning they support it without an inference profile (Amazon Bedrock's way to route across regions within a geography): `us-east-1` (N. Virginia), `us-east-2` (Ohio), `us-west-2` (Oregon), `eu-west-1` (Ireland), `eu-north-1` (Stockholm), `ap-northeast-1` (Tokyo) and `ap-southeast-4` (Melbourne). This team has no residency requirement and picks global.

**Step 4: compare the peak with the quota.** The default of 2 million input TPM is below the 3 million peak, so an increase is needed. Both figures fit under the ceilings that need no additional Anthropic approval, 5 million input TPM and 500,000 output TPM. Requests-per-minute (RPM) limits are enforced by AWS, so any RPM change goes to AWS Support.